**Three worked cases using Claude features shipped December 7–11, 2026**

*Case 1: a cleared conversation.* A developer working in the Claude desktop app clears a coding conversation by accident, quits, and later restarts the app. Anthropic's update from that week lets the developer undo the clear and recover the conversation, since the undo remains available after a restart.

*Case 2: a stopped workflow.* Another developer gives Claude Code a large job as a workflow, the feature that splits a big job across many agents, and stops it partway through. To continue without starting over, the developer presses `p` in `/workflows`, and the workflow picks back up. The same key applies if the workflow had failed rather than been stopped.

*Case 3: Microsoft 365 files and a firewall.* An admin's organization uses Claude Desktop on third-party (3P), meaning that Claude runs through a provider the organization chose. It also uses the Microsoft 365 connector, one of the connectors that let Claude work in other apps. The firewall rules were built from an allowlist exported before that week. The firewall allowlist in the Setup window now includes the hosts the Microsoft 365 connector gets file content from, so the admin exports the allowlist again and adds the new entries to the firewall rules. An organization that uses proxy rules adds the entries there.